**Trusted access programs** is the Amazon Bedrock console page for requesting zero data retention (ZDR) for your end customers, meaning your company's customers. Signed in to the AWS account you are setting up, find the **Zero Data Retention for Platforms** card and click **Request access**. Next click **Generate token**, copy the application token, and click **Continue to Anthropic**, which makes AWS open the Anthropic Verification Portal. The portal asks for the application token; paste it there and click **Continue**.